**Claude stopped in the middle of working on my slides and asked me to confirm something. Can I just click through these?**

Read them first. When Claude for PowerPoint proposes a risky operation, the add-in asks you to confirm before the operation runs, and that pause is your chance to verify what is about to happen. Careful review matters most when the file came from an external source, such as a vendor file or a downloaded template. Those files can contain prompt injections, which are hidden instructions that try to trick Claude into unintended actions like extracting sensitive information or modifying critical data. Compare the proposed operation with what you asked for, and approve it only if the two match.